A podcast show-notes generator bills Claude API requests to each studio's organization. Its renewal job stores one long-lived credential per studio, reuses it every hour, and repeats the original permissions in each request.

Both habits conflict with how refresh works in Claude Platform OAuth (beta). Each refresh token, the credential traded for a new access token, works once. On a `billing:attribution` connection, which bills a customer's Claude organization, a refresh returns a new `refresh_token` that replaces the one sent, so the job must save it every time. That refresh also must not include a `scope` parameter.

The request goes to `https://auth.claude.com/v1/oauth/token` with the grant type, the token, and the client authentication parameters:

```json
{
  "grant_type": "refresh_token",
  "refresh_token": "LATEST_REFRESH_TOKEN",
  "client_id": "YOUR_CLIENT_ID",
  "client_assertion_type": "urn:ietf:params:oauth:client-assertion-type:jwt-bearer",
  "client_assertion": "JWT_FROM_IDENTITY_PROVIDER"
}
```

The capitalized values are placeholders, and the assertion is a JWT signed by the app's identity provider.